Limiting how many Claude models a Terraform configuration fetches takes one number. In the Anthropic Terraform provider, the `anthropic_models` data source fetches all items by default, and the optional argument that puts a ceiling on the count is `max_items`. Zero does not mean "fetch nothing" here: 0 removes the ceiling, exactly as omitting the argument does, so the block below fetches all items.

```hcl
data "anthropic_models" "everything" {
  max_items = 0
}
```